**Questions and Answers: Scenarios and Sensitivity Grids in the dcf-model Skill**

Anthropic's dcf-model skill, found in the financial-services GitHub repository, gives Claude two ways to vary assumptions in a discounted cash flow (DCF) model: scenario cases and sensitivity tables.

*What does the downside scenario assume?*
The Bear case takes conservative revenue growth from the low end of the historical range and assumes that margins compress or do not expand. An increased risk premium raises its weighted average cost of capital (WACC). Terminal growth is lower and capital expenditure (CapEx) assumptions are higher.

*And the upside scenario?*
The Bull case uses optimistic revenue growth at the high end of projections along with significant margin expansion. A reduced risk premium lowers its WACC, terminal growth rises to 3.5-5.0%, and CapEx intensity is reduced.

*Which case specifies 2.5-3.0% terminal growth?*
That GDP-aligned range belongs to the Base case, which sits alongside Bear and Bull in the three-case framework.

*How does a sensitivity table differ from a case?*
A case sets revenue growth, margins, WACC, terminal growth and CapEx together. A sensitivity table tests two assumptions at a time, one along the row headers and one along the column headers, such as WACC against terminal growth.

*Are these tables made with Excel's Data Table feature?*
They are not. The skill defines them as simple 2D grids with headers and a regular Excel formula in each data cell, and it excludes the feature found under Data → What-If Analysis → Data Table. For a standalone .xlsx file, the formulas are written with the Python library openpyxl.